# Briefing: what `pptxgenjs` writes into a deck's XML

Anthropic's `pptx` skill, in the anthropics/skills repository, warns Claude about several places where the XML produced by the `pptxgenjs` library differs from what its method names or PowerPoint conventions suggest.

**Layouts, not masters.** Despite its name, `defineSlideMaster()` produces a slide layout. Each call adds one `slideLayoutN.xml`, and all of them sit under a single master that cannot be changed. The skill tells Claude to call them layouts in conversation with the user.

**Two unescaped strings.** The value of `pres.company` and the `title` given to `defineSlideMaster()` go into the XML as typed. A name like `"Harrow & Sons"` leaves `docProps/app.xml` or the layout unparseable, and the skill's `validate.py` fails. Write `&amp;` in those places, and repeat it in the matching `masterName`. The library does escape the deck's `title`, `subject` and `author`, section titles, `objectName`, notes and slide text.

**An element order to leave alone.** Inside `<p:presentation>`, the library puts `<p:notesMasterIdLst>` directly after `<p:sldIdLst>` and points both masters at one theme part. PowerPoint opens that without complaint. If the element is moved, the same deck can no longer be opened, so the children of `<p:presentation>` must never be reordered.

**Theme colors added afterward.** For structured decks, the skill ships `scripts/apply_theme.js`, a Node module. Called after `pres.writeFile()`, it writes the colors of a `THEME` object and its name, escaped for XML, into the deck's theme:

```js
const { applyTheme } = require("<this skill's directory>/scripts/apply_theme.js")
await applyTheme("deck.pptx", THEME)
```

The same step is available from the command line as `node scripts/apply_theme.js deck.pptx theme.json`.